While tidying an old repository, the sole developer of a veterinary clinic's appointment assistant opens the model reference and sees the word "Legacy" beside the model her app calls, `claude-opus-5-5`. She wonders whether pet owners are about to get error messages when they book a check-up.

They are not. Claude Opus 5.5 has the status "Active (legacy)", which means it is still available and her requests can keep using that ID. The label tells her that a newer model has become the current one in the Opus line: Claude Opus 5.6. Anthropic suggests that users of Claude Opus 5.5 consider migrating to it, and publishes a migration guide covering what changes between the two versions. She can leave the assistant running today and read that guide to plan the move.